**Q: I'm writing my Claude Code status line in Python, and a teammate is doing one in Node. What's the clean way to read rate limit usage that might not be there?**

In Python, chain `.get()` calls with empty-dict defaults, then test against `None`:

```python
parts = []
rate = data.get('rate_limits', {})
five_h = rate.get('five_hour', {}).get('used_percentage')
if five_h is not None:
    parts.append(f"5h: {five_h:.0f}%")
```

Your teammate can use optional chaining and a `!= null` test in Node.js:

```javascript
const parts = [];
const fiveH = data.rate_limits?.five_hour?.used_percentage;
if (fiveH != null) parts.push(`5h: ${Math.round(fiveH)}%`);
```

`data` is the parsed session JSON from stdin, and `five_hour` is the rolling subscription window. Both need this care because `rate_limits` appears only after the first API response, for claude.ai Pro, Max, and Ultra subscribers or behind a Claude apps gateway with spend limits.